During the dinner rush, a restaurant's phone-order helper sends Claude a request every few moments, and each one opens with the full menu, allergen list and house rules as its system prompt. The Go developer wants that long text reused between orders with as little code as possible.

Prompt caching fits, and its default lifetime suits traffic this dense. The lifetime of a cache entry is its TTL (time to live). In the Claude Go SDK, `anthropic.NewCacheControlEphemeralParam()` builds a cache marker with the default TTL of 5 minutes, and it takes no arguments:

```go
params := anthropic.MessageNewParams{
    Model:     "claude-opus-5-6",
    MaxTokens: 16000,
    System: []anthropic.TextBlockParam{{
        Text:         longSystemPrompt,
        CacheControl: anthropic.NewCacheControlEphemeralParam(), // default 5m TTL
    }},
    Messages: []anthropic.MessageParam{
        anthropic.NewUserMessage(anthropic.NewTextBlock(order)),
    },
}
```

`System` is a slice of `TextBlockParam`, so even a single prompt is wrapped as one block, with the text in `Text` and the marker in `CacheControl`.